# Adding a skill and reading it back from Python

Adding a new skill through the Anthropic Python SDK means a POST request to /v1/skills, while looking up an existing skill by its ID means a GET request to /v1/skills/{skill_id}. Either way, the object that comes back has the type `BetaSkill`. Both operations are in beta, so they sit under the client's `beta` namespace: the POST is `client.beta.skills.create(**params)` and the GET is `client.beta.skills.retrieve(skill_id)`.

```python
# client is the SDK client; params holds the creation parameters
new_skill = client.beta.skills.create(**params)

# skill_id identifies an existing skill
existing_skill = client.beta.skills.retrieve(skill_id)
```